**Q: I heard Anthropic's demo of a Claude prior authorization review shows where each check came from. Is that right?**

Yes. The sample review on Anthropic's healthcare solutions page, which uses illustrative data, ends with an audit trail. The provider NPI (National Provider Identifier) lookup cites the NPI Registry MCP, the ICD-10 diagnosis code validation cites the ICD-10 Database MCP, the coverage search cites the CMS Coverage Database MCP, and the documentation review cites uploaded files. MCP stands for Model Context Protocol.

Above that trail, the sample shows Claude verifying the NPI, the CPT procedure code (32405), the ICD-10 code (R91.1) and the coverage policy (LCD L38319). It then marks four medical necessity criteria as met and recommends approval.